Someone who wants ad concepts in Canva that can be tested, along with versions made for specific placements, can find a skill for that in the Canva Design Skills - Automations.app plugin, which Automations.app lists in the Claude marketplace. The listing states one limit: no ads are launched. This ad design skill goes by the name canva-ad-creative.